A product designer hands over mockups for a sales team's Zoom app. One button makes the app larger to fit a wide pricing table, a link opens the company's website, and a short alert appears when a quote is ready. The developer has to match each to a call.

These are the three UI APIs of the Zoom Apps SDK (`@zoom/appssdk`), shown in the API reference of the Zoom plugin for Claude:

```javascript
await zoomSdk.expandApp({ action: 'expand' }); // or 'collapse'
await zoomSdk.openUrl({ url: 'https://example.com' });
await zoomSdk.showNotification({ title: 'Alert', message: 'Something happened!', type: 'info' });
```

`expandApp` handles both directions, with `action` set to `'expand'` or `'collapse'`. `openUrl` takes the address in a `url` field. `showNotification` takes a `title`, a `message` and a `type`, for example `'info'`. The developer puts the quote wording into `title` and `message`.